**Where to start when building Claude Code hooks**

For a developer writing a first hook (a shell command that Claude Code executes automatically when a targeted event occurs), Anthropic's article "Claude Code power user customization: How to configure hooks" advises: "Start with one simple hook that solves an actual friction point in your workflow." Once that hook works, you expand based on what you learn. The starting point that the article suggests, because its feedback can be seen right away, is a formatter hook on the PostToolUse event.